Wei Ling, a desktop support specialist at a manufacturing firm, has been told that the identity provider and the LLM gateway are ready. She needs to point Claude Desktop at the gateway so that people log in through the browser instead of using a shared key. The address in her notes ends in `/v1`.

Gateway single sign-on is configured in Claude Desktop's in-app configuration window, opened from **Developer > Configure Third-Party Inference…**. In the **Connection** section, she sets **Inference provider** to **Gateway** and **Credential kind** to **Interactive sign-in**.

For **Gateway base URL**, she enters the gateway's address and drops the `/v1` from the end, because the app adds `/v1/messages` itself. A correct value looks like this:

```text
https://llm-gateway.example.corp
```

Next come the **Gateway SSO IdP (OIDC)** fields, where she enters the client ID and issuer URL of the application registered with the identity provider.